**Briefing: the Growthbook plugin in the Claude marketplace**

*What it is.* Growthbook is a plugin listed in the Claude marketplace. It is an MCP server for interacting with GrowthBook, which the listing describes as "an open source feature flagging and experimentation platform."

*Who makes it.* The plugin is made by Ryan Feigenbaum. Its developer tier is Verified, the label for plugins that come from developers whose identity Anthropic has verified.

*What it does.* According to its listing, the GrowthBook MCP Server enables AI assistants to interact with GrowthBook. A user can create feature flags, set up A/B tests, analyze experiment results and manage the experimentation workflow, all directly from an AI coding assistant.

*How it is used.* The user asks Claude for the work in ordinary language. The listing offers four sample requests:

1. "Create a feature flag called `new-checkout` that defaults to `false`"
2. "Summarize my last 20 experiments"
3. "Create an A/B test comparing two checkout button colors - control with `#007bff` and variation with `#28a745`"
4. "Search the GrowthBook docs for how to set up a fact metric"

The first request creates a flag with a default value, and the third sets up a test with two versions, a control and a variation. The second reviews past experiments, while the fourth looks up instructions in GrowthBook's documentation.